`_method` is a parameter that some servers honor when they route a request. It is one of the things to plan for in a request hook, the optional executable named `request` that Claude Code's self-hosted Agent Proxy runs before Anthropic checks a request. When a host honors `_method`, write the hook's rule for that host to match the way that particular server reads the parameter.